A trusted organization's credentials are sorted by type when Claude API calls are migrated out of `limited` cloud sandboxes in Claude Managed Agents (beta). A trusted organization is an outside organization whose credentials you allow in your sandboxes. Its API keys and access tokens are not counted as another organization's keys, so the migration leaves them in place. Its Claude Code routine tokens are counted as another organization's keys despite the trust. Whatever stays is handled in a separate job that moves the remaining calls out and removes the keys.